**`python stream_voice_assistant_websocket.py`**

The command `python stream_voice_assistant_websocket.py` starts the complete voice assistant that accompanies the Claude Cookbook notebook "Low latency voice assistant with ElevenLabs". The Python script it runs records from the microphone, transcribes with ElevenLabs speech-to-text, streams Claude's replies with conversation history and speaks them through WebSocket-based text-to-speech in a continuous conversation loop.

```bash
python stream_voice_assistant_websocket.py
```